The `ANTHROPIC_API_KEY` environment variable ranks between other Claude API credentials. A credential that code passes to the Claude SDK comes before it. A CLI sign-in and Workload Identity Federation come after it: when the variable is set, the SDK and the `ant` CLI use its key and don't look for either of those two methods.